**Why no row shows a project**

If not a single row of a Usage and Cost Analytics API report has a project, check whether the request groups by project, since the ID stays empty otherwise. Empty means `null`, which appears as `None` in Python, `nil` in Ruby, `Optional.empty()` in Java, and `""` in Go. The field to group by is `claude_project_id`, spelled `claudeProjectId` in Java, `claudeProjectID` in PHP, and `ClaudeProjectID` in C# and Go. Reports by project are a beta feature.